An Enterprise Frontier Safeguards (beta) application to Anthropic must name a security contact who is reachable 24/7. Your security team is the group that provides this detail, and since most answers in the application come from other teams, ask for it early. Companies applying from Claude Platform have one more condition to meet: the security contact has to be on the company's email domain.